The results helper of Anthropic's Python async tool loop for the Claude Messages API can rebuild the last message, on the assumption that it contains only results:

```python
def add_results(results: list[ToolResultBlockParam]) -> None:
    if last_results:
        messages.pop()
    for result in results:
        last_results[result["tool_use_id"]] = result
    messages.append({"role": "user", "content": list(last_results.values())})
```

That suits a program with one user message at the start. For more messages, store the user's text separately, and have the helper build each `user` message with the text after the results. Also stop waiting when the user writes, during a held `wait` call and after Claude ends its turn.